The nightly job that tests Noor's coding agent launches Claude Code thirty times, and a colleague has suggested a flag that shortens startup. Before approving the change, she checks what the speed costs.

The flag is `--bare`. It makes a non-interactive Claude Code run start faster, and it does so by skipping CLAUDE.md, skills, and hooks. Noor's job is an eval suite, a set of task prompts with checks that runs whenever the agent's configuration changes, and those skipped files are exactly what it is testing. Do not add `--bare` to such a suite.

The command stays as it is, with `$eval` holding the path of an eval's JSON file:

```bash
claude -p "$(jq -r '.prompt' $eval)" \
  --allowedTools "Read,Edit,Bash(make test)" \
  --output-format json > /tmp/result.json
```

Noor declines the suggestion and explains in her review which files the flag would skip.